Cache hits and refreshes, the reads of a stored prefix in Claude prompt caching, are priced below base input at a rate that varies by model. The multipliers on the base input token price are:

- 0.025x for Claude Fable 5.2, Claude Mythos 5.2, Claude Fable 5.1 and Claude Mythos 5.1.
- 0.05x for Claude Opus 5.6, Claude Opus 5.5, Claude Sonnet 5.6 and Claude Sonnet 5.5.
- 0.1x, the standard rate, for every other model.

A cost estimate therefore has to name the model before it can state a read price.